When a plant is unable to build a job the way the customer specified it, the claude-for-manufacturing plugin does not quote by default. An explicit override is needed before its `quote-build` skill will produce a quote, and the constraint that disqualified the job must then appear on the exclusions list. The plugin's intake form contract marks this situation with the field `hard_disqualifier_stopped` set to true.